Anyone sorting out which files a skill in the Zoom plugin for Claude must have can find the distinction in the plugin's UI Toolkit 5-Minute Preflight Runbook, in the anthropics/knowledge-work-plugins repository. That runbook calls itself "an operational convention (recommended), not a required skill file." The file it names as the agent-skill standard entrypoint, and as a convention for navigating larger skill docs, is `SKILL.md`.